Retraction of unsupported claims is a post-drafting check within the verify-with-citations strategy. Once Claude has generated a response, it looks for a supporting quote for each claim and must withdraw any claim that has none. For a press release, the instruction can read:

```text
After drafting, review each claim in your press release. For each claim, find a direct quote from the documents that supports it. If you can't find a supporting quote for a claim, remove that claim from the press release and mark where it was removed with empty [] brackets.
```

This reduces hallucinations (incorrect or context-inconsistent text) without eliminating them.